**When a Claude model refuses and I resend the request to a second model, does the retry replace the first charge?**

It doesn't. On Claude Platform, a retry on another model (the fallback model) is a separate charge, priced at that model's rates, and it is added to whatever the refusal cost. If the refusal wasn't billed, you pay for the retry alone. If it was billed, you pay for both attempts, each at the prices of the model that ran it. Say Claude Opus 5.5 declines and Claude Opus 4.8 answers: input on the retry costs Opus 4.8's $5 per million tokens, while a billed refusal uses Opus 5.5's $4 per million.